**Decision Guide: What to Ask the CoinGecko Connector for Claude**

The CoinGecko connector gives Claude access to live crypto market data. Choosing a request comes down to how many coins the question involves.

**Is the question about the entire market?** Ask for the global snapshot, which tracks the crypto market overall.

**Is it about groups of coins?** The connector shows which sectors and narratives are in the lead. DeFi is the example that its listing names.

**Is it about what is moving today?** The connector surfaces today's trending coins, plus the top gainers and the top losers.

**Is it about a few specific coins?** A side-by-side comparison accepts 2–4 coins and reports price, market cap, FDV and performance.

**Is it about one coin?** The listing states that real-time price, market cap, trading volume and rank are available for 20,000+ coins.

Behind these requests sit twelve tools. Grouped by how their names begin, they are:

- Names starting with `get-coin-`: `get-coin-history`, `get-coin-info`, `get-coin-market-chart`, `get-coin-markets`
- Other names starting with `get-`: `get-categories`, `get-crypto-news`, `get-global-market`, `get-top-gainers-losers`, `get-trending`
- The remaining three: `compare-coins`, `search-coingecko`, `send_feedback`

A market-wide question and a coin-level question can be chained. A user might first check which coins are trending today, pick up to four of them, and then ask the CoinGecko connector to compare that short list side by side.